**Shipping new files for an existing Plugin**

When an organization-owned Plugin on the Claude platform needs a newer release, its files are uploaded as an additional version of that Plugin. Whether members receive it depends on pinning: with no pin in place the upload becomes the served version, while a pinned Plugin keeps serving its pinned version. The request is `POST /v1/organizations/plugins/{plugin_id}/versions`, which the beta organization Plugins API calls Create Plugin Version.